**Q: I need to branch on user, assistant and system messages in a C# chat app. What does the `Anthropic` v13 package give me for that?**

There are two routes in v13 (API version `2026-10-21`), where `MessageParam` is a union of one class per role. The first is comparing the role, which now holds a `MessageParamRole`, or a `BetaMessageParamRole` in beta:

```csharp
if (message.Role.Value() == MessageParamRole.Assistant) { }
```

The second is getting the role's class through `TryPickUser`, `TryPickAssistant`, `TryPickSystem`, `Switch`, or `Match`.

Take the second route if a branch produces a modified message. You can read `Role` and `Content` on the union but can't set them, so a `with` expression has to be applied to the class for the role.